After a management decision, Omar is told to stop his company from sharing developers' coding sessions with Anthropic. The account is on prepaid billing and is enrolled in the Development Partner Program, Anthropic's optional program for sharing Claude Code sessions.

The opt-out is for an admin whom the organization has authorized to enter into agreements. Omar qualifies, so he follows these steps:

1. In the Claude Console, he goes to the Data privacy page. If a Data controls page opens instead, he scrolls down.
2. He finds "Join our Development Partner Program to help improve Claude."
3. He clicks "Leave."
4. He clicks "Leave Development Partner Program" to confirm.

Omar reports two consequences to management. Previously shared data is retained for up to two years, and the organization can't rejoin from the Claude Console after leaving.